**What exactly is the Ninout connector I keep seeing in the Claude marketplace?**

The Ninout connector is the official connector for Ninout, the platform behind three services: Ask One, CREATIVE SURVEY, and Fan Fan Fan. Its listing in the Claude marketplace carries the tagline "Design, publish, and analyze forms entirely in chat." With the connector added to Claude, you design, build, publish, and analyze forms entirely through conversation. No admin screen is required for that work, because you describe what you want to Claude instead. Two conditions apply before you can use it: you need an account for Ask One, CREATIVE SURVEY, or Fan Fan Fan, and you need a contract for the Ninout MCP option.